Akil — New York City, a Claude plugin for exploring NYC public records, offers two ways to sign in: with Google or with an email code. A person who is new to Akil gets an account in the same step, since Akil creates a free account during sign-in.